While reviewing a classmate's pull request for a group project, Jonah notices a long string beginning with `sk-ant-` typed directly into the workflow file. His classmate says it was the quickest way to get things running.

The workflow uses the Claude Code Base Action, a GitHub Action that runs Claude Code. Its README is explicit on this point: "Never commit API keys directly to your repository! Always use GitHub Actions secrets." A hardcoded value exposes the key. This pattern is marked wrong:

```yaml
anthropic_api_key: "sk-ant-..."
```

This pattern is marked correct, because it reads the key from GitHub secrets:

```yaml
anthropic_api_key: ${{ secrets.ANTHROPIC_API_KEY }}
```

Jonah asks his classmate to add the key as a repository secret named `ANTHROPIC_API_KEY` and to change the line to the second form, so the workflow file holds only a reference.